**When a tool's answer includes a picture**

A plain string cannot carry a photo, so a client tool that produces one needs the list form of its result on the Claude API. Encode the picture as base64 and pair it with any text:

```json
"content": [
  {"type": "text", "text": "15 degrees"},
  {"type": "image", "source": {"type": "base64", "media_type": "image/jpeg", "data": "/9j/4AAQSkZJRg..."}}
]
```

This list is the `content` of the `tool_result` block answering Claude's call, and the second entry is an `image` block.